**Pull request description: resend cut-off answers with a larger token limit**

*Problem.* Our TypeScript service runs the Claude SDK tool runner (beta) with `max_tokens: 1024`, and long itineraries stop with the reason `max_tokens`. We want to discard the partial answer and resend the turn. That is one of the three purposes of taking over the runner's message history, alongside injecting a follow-up message and building a tool result ourselves. A takeover happens by modifying state inside the loop body.

*Change.*

```typescript
const MAX_TOKEN_CEILING = 8192;

for await (const message of runner) {
  if (message.stop_reason === "max_tokens") {
    const current = runner.params.max_tokens;
    if (current >= MAX_TOKEN_CEILING) {
      break;
    }
    const doubled = Math.min(current * 2, MAX_TOKEN_CEILING);
    runner.setMessagesParams((params) => ({ ...params, max_tokens: doubled }));
  }
}
```

The runner is also now created with `max_iterations: 10`.

*Why it works.* `runner.params` exposes the current request parameters and `setMessagesParams()` replaces them. In TypeScript that call, like `pushMessages()`, marks the state as ours. The iteration's assistant message and tool result are dropped even though only `max_tokens` changed, and the next request carries our state. The truncated text never enters the history, and the same turn goes out again with more room.

*Points for reviewers.* The state change sits inside the `if` on purpose. Every other message leaves state untouched, which lets the runner append tool turns and exit on a turn with no tool calls. Three things limit the retries: `Math.min` caps the limit at 8192, the `break` stops once that ceiling is reached, and `max_iterations` bounds the whole loop. Anyone copying the bound to another SDK should note the spellings: `max_iterations` in Python, `maxIterations` in C# and PHP, `.maxIterations()` in Java, and `MaxIterations` in Go.